Having someone unfamiliar with the topic follow the steps is one way to test a knowledge base article, and following those steps yourself is the other. Either method satisfies the instruction "Test your articles", which is one of the knowledge base writing best practices listed in the /kb-article skill of the customer-support plugin, published in Anthropic's knowledge-work-plugins repository on GitHub.